Monday morning, the operations engineer for a meal-kit subscription service discovers that an agent was paused over the weekend and that nobody was told. The daily review had worked, but no message ever reached the team.

Risk detection in self-hosted Claude Managed Agents, the daily review of agent sessions by Claude, delivers its alerts by email. It sends one when a daily check finds new high-risk sessions or pauses an agent. To send anything, the server needs a mail server, which is connected once by configuring the server for email. Setting up email is a recommended best practice for this feature. With it in place, the engineer gets a message such as a notice that an agent has a new high-risk session, flagged for using a credential it wasn't given.